Keep-or-delete is the wrong first question for a sampling argument if the call's model is no longer served. Nothing useful can be decided about `temperature`, `top_p` or `top_k` until the call names a working Claude model, because acceptance on API version `2023-06-01` differs from model to model. During an `anthropic` Python SDK 1.x upgrade, such a call is a model migration before it is a parameter cleanup. Retirement is judged on the platform in use, and Amazon Bedrock and Google Cloud Vertex AI set their own schedules.